Version 18 of React, not 17 and not 19, is what a project must install before using Zoom's pre-built video components. The command `npm install react@18 react-dom@18` adds it as a required peer dependency. This version requirement belongs to the Zoom Video SDK UI Toolkit (`@zoom/videosdk-zoom-ui-toolkit`), and the partner-built Zoom plugin for Claude lists it first among the common gotchas in its pre-built video UI guide.